A backend developer at a small logistics firm has been told to start building with Claude and wants free-standing lessons to work through, written by the company that makes the model. Anthropic publishes its educational courses on GitHub, in the repository anthropics/courses. According to its README, the repository currently contains five courses: Anthropic API fundamentals, the Prompt engineering interactive tutorial, Real world prompting, Prompt evaluations, and Tool use. Together they cover working with the Claude SDK, prompting techniques, testing prompt quality, and implementing tool use in workflows with Claude. The developer can open anthropics/courses on GitHub, read the README that lists all five, and follow the link to whichever course is needed. The README also suggests an order, which begins with Anthropic API fundamentals.